**Archiving a busy subagent in Claude Managed Agents**

*"A summarizer subagent is still working on files I no longer need. Can I archive its thread right now and move on?"*

Not while it is running. In a Claude Managed Agents (beta) multiagent session, a thread, meaning one agent's context-isolated event stream, must be idle before it can be archived. Stop the summarizer first with a `user.interrupt` that names its thread, then archive it once it is idle. In Python, with `thread_id` holding the thread's ID:

```python
client.beta.sessions.events.send(
    session.id,
    events=[{"type": "user.interrupt", "session_thread_id": thread_id}],
)
```

One kind of thread falls outside this rule. If the summarizer's thread belongs to a dynamic workflow run, it cannot be archived at all while that run is still open.